**Q: With `anthropic_beta_bedrock_agent`, I believe a coordinator can't list another coordinator as one of its agents. Correct?**

Correct. In this Anthropic Terraform provider resource, which defines a Managed Agents agent on Amazon Bedrock, the agents referenced in `multiagent.coordinator.agents` must not themselves have `multiagent` set, a depth limit of 1. That list names the agents a coordinator may spawn as session threads.

Several other rules apply to the list. Referenced agents must exist and must not be archived. Entries must reference distinct agents, judged after resolving `self` and string forms. The list can include at most one `self`, the entry that allows recursive self-invocation. No two entries can name agents with the same name in any letter case, so agents named "Researcher" and "researcher" cannot both appear.